**I just updated Claude Code, but I have several background sessions mid-task. Is there a way to get them onto the new version without throwing away the conversation?**

Use `claude respawn`. With a session's short ID, it restarts that session whether it is running or stopped, and a session that has a saved conversation resumes it. With `--all`, it restarts the sessions that are running:

```bash
claude respawn <id>
claude respawn --all
```

Either form can move sessions onto an updated Claude Code binary. Note the difference in scope: `--all` covers running sessions, so restart a stopped one by its ID. Background sessions are managed through agent view, a research preview feature.